**Search Console Skills - Automations.app: an overview**

Search Console Skills - Automations.app is a plugin in the Claude marketplace. Automations.app made it, and the marketplace files it under two categories, Marketing and Websites. Its developer tier is Verified. A Verified plugin comes from a developer whose identity Anthropic has verified, so the label is a statement about who the developer is.

The marketplace listing describes the plugin as 12 advanced Search Console SEO operations skills, SEO being search engine optimization. The listing gives nine subjects for them: content decay, search demand, CTR (click-through rate) experiments, competing URLs, localization, brand strategy, migrations, structured data and decision logs.

Two of the skills illustrate how the listing describes an individual skill's job. The first, `sc-click-session-reconciliation`, deals with three kinds of measurement: authorized Search Console clicks, analytics sessions and business conversion events. It explains the differences between them, and it does so before an SEO outcome report is created.

The second, `sc-competing-url-treatment`, belongs to the subject of competing URLs. It evaluates evidence about overlapping URLs and then designs an editorial treatment decision that is reversible. Its description sets two limits. The skill does not assume cannibalization, the situation in which a site's own pages compete with one another in search, and it does not consolidate pages automatically.